`extraKnownMarketplaces` in Claude Code managed settings gives Claude Code a marketplace to clone itself. For Claude Desktop on 3P, the entry is required whenever the same settings name a plugin in `enabledPlugins`, even if Claude Desktop's `allowedPluginMarketplaces` already lists the marketplace. Claude Code ignores the copy of such a plugin that Claude Desktop delivers, so the plugin doesn't load without the entry.

```json
"extraKnownMarketplaces": {
  "acme-internal": {
    "source": { "source": "git", "url": "https://git.acme.example.com/claude-plugins.git" }
  }
},
"enabledPlugins": {
  "prompt-guard@acme-internal": true
}
```

Claude Code's own clone follows a branch or tag, not the commit pinned for Claude Desktop.